An event planner types a loose question: "What did Priya say in that email last month about the venue decision for the spring conference?" She is unsure whether such a casual sentence gives a search tool enough to work with.

The `search` skill in Anthropic's enterprise-search plugin has Claude parse a query for five things before building any searches. Intent is what the user wants: a decision, a document, a person, a status update or a conversation. Entities are the people, projects, teams and tools mentioned. Time constraints are recency signals such as "this week", "last month" or specific dates. Source hints point to a tool, as in "that email" or "the doc". Explicit filters are operators such as `from:`.

Her sentence supplies an intent (a decision), entities (Priya, the conference), a time constraint ("last month") and a source hint ("that email"). It contains no explicit filter.